Human-like communication was the quality that one accounting executive highlighted when his firm surveyed the models offered on Amazon Bedrock. In his words, the models in the Claude 3 family "felt like the first AI models that allow you to communicate like a human," and Claude stood out right away. The speaker was AJ Yawn, who held the role of Partner in Charge for Product and Innovation at Armanino.